A Claude Console organization that needs near-complete coverage of the Admin API, OAuth-only endpoints included, uses an OAuth token with the `org:admin` scope. Once the token is placed in `ANTHROPIC_AUTH_TOKEN`, the `ant` CLI and a default Anthropic SDK client find it automatically, and it travels as `authorization: Bearer`. Reading the Activity Feed of the Compliance API calls for a different credential, an Admin API key (`sk-ant-admin...`), because the `org:admin` token does not cover it.